# The `signature` error text, piece by piece

The Claude API's thinking `signature` error is a 400 that reads:

```text
messages.1.content.0: Invalid `signature` in `thinking` block. The block is bound to a different conversation. Remove the block, or set `thinking.block_binding.prefix_mismatch_behavior` to "drop_block".
```

It opens with the block's position, and further text may follow that names what changed. "A different conversation" refers to different content ahead of the block, since preserved thinking's prefix check never compares users or sessions. Read the wording closely, because other errors can resemble this one.